Skiers stop at a touchscreen beside the lift line to ask which runs suit a beginner. They have gloves on and a chair to catch, so the resort's developer needs the answer on screen as quickly as possible without it being careless.

For speed-critical applications on the Claude API, the model to choose is Claude Haiku 5.5 (`claude-haiku-5-5`). It offers the fastest response times while maintaining high intelligence. Its main control for speed and cost is effort, and `low` is both the fastest and the cheapest level. In the Python SDK, effort goes in `output_config`:

```python
client = anthropic.Anthropic()

message = client.messages.create(
    model="claude-haiku-5-5",
    max_tokens=1024,
    output_config={"effort": "low"},
    messages=[
        {
            "role": "user",
            "content": "In 2 sentences, suggest a run for a beginner from this list: [trail list]",
        }
    ],
)
```

The `max_tokens` value of 1024 leaves room for thinking in addition to the short answer.